**Decision Guide: Does Material Count as a Contribution to claude-tag-plugins?**

The Individual Contributor License Agreement (CLA) v2.2 for Anthropic's claude-tag-plugins project applies to "Contributions," and these questions follow its definitions.

**Is the material an original work of authorship?** A Contribution has to be one. Modifications or additions to an existing work qualify. Under Section 5, the Contributor represents that each Contribution is their original creation, and submissions on behalf of others are handled under section 7.

**Is it being sent intentionally, and for the right purpose?** The definition covers work intentionally submitted to Anthropic for inclusion in, or documentation of, any product that Anthropic owns or manages. The CLA calls those products the "Work."

**Does the channel count as submitting?** "Submitted" means any electronic, verbal, or written communication sent to Anthropic or its representatives. The CLA's non-exhaustive list names electronic mailing lists, source code control systems, and issue tracking systems managed by or on behalf of Anthropic for discussing and improving the Work.

**Has it been marked as excluded?** Communication falls outside the definition when the sender conspicuously marks it, or otherwise designates it in writing, as "Not a Contribution."

**Are third-party restrictions attached?** If so, Section 5 has the Contributor represent that the submission includes complete details of any associated third-party license or other restriction of which they are personally aware, related patents and trademarks among them.

**Does timing matter?** The terms apply to present and future Contributions alike. In return, Anthropic commits not to use them contrary to the public benefit or inconsistently with its bylaws, meaning the bylaws in effect when the Contribution was made.